**Questions and answers: cloud chats and remote sessions in the Compliance API**

*Which endpoint returns a unified Claude experience chat that partly ran in the cloud?*
The Compliance API chat endpoints return it, cloud portion included. Like the session endpoints, they use a Compliance Access Key with the `read:compliance_user_data` scope.

*Why does similar content show up in the remote session list?*
For Claude Enterprise organizations, `GET /v1/compliance/apps/sessions/remote` also lists the sessions in which such a chat continues. They are labeled `cowork_remote` in `product_surface`, the field naming the product that created a session. An export that includes chats and remote sessions repeats most of that work.

*Can the duplicate be discarded?*
Keep both records, since either may contain something unique. A long pasted text or an attached file is missing from the remote session's user messages, usually without any indication, while the chat lists it in `files`.

*Does `cowork_remote` always mean a continued chat?*
It does not. The value covers Cowork sessions in the cloud generally, including those started on claude.ai web or mobile and cloud runs of Cowork scheduled tasks.

*How is the remote session's own transcript fetched?*
The list returns metadata only. Take a session's `id` and call `GET /v1/compliance/apps/sessions/remote/{session_id}/messages`, which returns that one transcript.

*Do those calls have their own limit?*
Both the list and the messages endpoint count against the shared Compliance API rate limit, and also against a second request budget specific to the remote session endpoints.